The contact-research skill belongs to the partner-built Common Room plugin in Anthropic's GitHub repository anthropics/knowledge-work-plugins. It guides Claude in researching one person with Common Room data and writing up a contact profile. Its rule for that profile is short: "Include only sections data was returned for; omit the rest." If Common Room returns no scores for a contact, for instance, the skill has Claude drop the Scores section altogether instead of printing it empty.